The sub-agent architecture of Claude Managed Agents lets Pendo define agents in plain language, according to Zain Lakhani, Chief AI Officer of the product analytics company. He said Pendo's designers and product managers (PMs) are the ones defining the sub-agents and how the intelligence should work, and they do not need to be engineers to do it. Other frameworks that Pendo tried required writing a lot of code and constructing one's own graphs and nodes.